An immunologist cares less about whether a designed protein attaches to a receptor than about whether it would get in the way of the receptor's usual partner. Section 2, Function, of the binder-gauntlet dossier template covers this. Binder-gauntlet is the skill for de novo miniprotein binders in Anthropic's life-sciences GitHub repository. The check is a superposition test, in which the design is overlaid on the complex of the target with its natural partner or a known ligand. For each design the dossier reports the clash volume or clashing-atom count, the footprint overlap fraction, and a "predicted blocker yes/no" call. The call is a prediction, and like every section of the dossier, Function ends by stating what it does not establish.